The gap-surfacer skill of Anthropic's regulatory-legal plugin (claude-for-legal repository) tells Claude to record reminder timestamps in the gap tracker to avoid repeat nags. It also applies per-send confirmation, the rule that a Slack message is previewed and sent only after an explicit yes, to batches of reminders. Previewing a batch with wording like "you're about to send 12 DMs" and waiting for a yes satisfies the rule. Silently firing the batch does not.